**Worked example: the life of a shared space in the Zoom Team Chat API**

This example follows one shared space through the endpoints listed in the Team Chat reference of the partner-built Zoom plugin (repository anthropics/knowledge-work-plugins). Paths are relative to `https://api.zoom.us/v2`, `{spaceId}` stands for the space's ID, and the name beside each call is its operation ID.

A developer first checks which spaces exist and then creates a new one. Both calls go to the collection path.

```
GET  /chat/spaces    listSharedSpaces
POST /chat/spaces    createSpace
```

Reading the space back and changing its settings both use the path with the ID.

```
GET   /chat/spaces/{spaceId}    getASharedSpace
PATCH /chat/spaces/{spaceId}    updateSharedSpaceSettings
```

People come next. The `members` path adds them with POST, lists them with GET and removes them with DELETE.

```
POST   /chat/spaces/{spaceId}/members    addSpaceMembers
GET    /chat/spaces/{spaceId}/members    listSharedSpaceMembers
DELETE /chat/spaces/{spaceId}/members    deleteSpaceMembers
```

To see the space's channels, the developer sends GET to the `channels` path. A PATCH to that same path moves shared space channels.

```
GET   /chat/spaces/{spaceId}/channels    listSharedSpaceChannels
PATCH /chat/spaces/{spaceId}/channels    updateSharedSpaceChannels
```

When someone else is to own the space, ownership is transferred through a dedicated `owner` path.

```
PATCH /chat/spaces/{spaceId}/owner    transferSpaceOwner
```

Finally, the space is deleted.

```
DELETE /chat/spaces/{spaceId}    deleteSpace
```

PATCH appears three times in this sequence with three meanings: it updates settings on the space path, moves channels on the `channels` path and transfers ownership on the `owner` path. The plugin's reference advises checking each operation's exact scopes on its Zoom API Hub page before implementation.